**Q: I keep finding old posts about the "Claude Code SDK" for Python. Is that a different product from the Claude Agent SDK?**

They are the same SDK under two names. Version 0.1.0 of the Python SDK renamed the Claude Code SDK to the Claude Agent SDK. The new name was chosen to reflect what the SDK can do: build AI agents across all domains, not just coding. Posts that describe the 0.0.x Python releases refer to the period before the rename. Be careful when copying their code, because 0.1.0 also brought breaking changes. For example, the options type `ClaudeCodeOptions` became `ClaudeAgentOptions`, and the Claude Code system prompt stopped being included by default.